**I had a subagent in Claude Code start a server in the background, expecting to use it afterward. It was gone once the subagent finished. Bug?**

No, that's the expected behavior. In Claude Code, a background command started by a foreground subagent lasts only as long as that subagent's run. When the run ends, the command ends with it. How the run ended makes no difference: the background command stops whether the subagent finished its work, failed, or was interrupted. A server or other long process that a foreground subagent launches in the background therefore won't be available to you after the subagent is done, so plan around that lifetime when the process is needed later.